**Q: I've practiced for years, and I figure privacy-legal just records whatever statute number or deadline I give it during setup. Is that how it works?**

Not quite. The cold-start-interview skill of privacy-legal (anthropics/claude-for-legal) tells Claude to check legal facts you state before writing them into the configuration, when they are something it can sanity-check. That covers rule citations, statute numbers, case names, deadlines, thresholds, jurisdictions and registration numbers.

If your answer conflicts with Claude's understanding or with something you pasted, the skill has it raise the conflict in this form: "You said the threshold is X; my understanding is Y — can you confirm which goes in the profile? `[premise flagged — verify]`" The skill's reason is that a wrong fact written into CLAUDE.md, the plugin's configuration file, propagates into every future output.